**Empty `ANTHROPIC_API_KEY` or `ANTHROPIC_AUTH_TOKEN` in the Ruby SDK**

`ANTHROPIC_API_KEY` and `ANTHROPIC_AUTH_TOKEN` are the first two places the Claude API Ruby client looks when `Anthropic::Client.new` receives no credential. In the release for API version `2026-10-21`, either variable counts as unset if its value is empty, so the lookup moves on to the next source. Earlier versions let an empty `ANTHROPIC_API_KEY` hide the token and everything after it: `ANTHROPIC_PROFILE`, the workload identity federation variables, and the active profile on disk.

```ruby
# ANTHROPIC_API_KEY is empty, ANTHROPIC_AUTH_TOKEN holds a token
Anthropic::Client.new # uses the token
```